A frontend developer's script adds a divider under each of Claude's replies in her interactive Claude Code sessions. Some replies get the divider and others don't. Her script exits early whenever the incoming text is empty.

That early exit causes the gap. The script is a MessageDisplay hook, which Claude Code calls with each batch of newly completed lines in the `delta` field. In interactive runs, when a message ends on a newline, the last batch arrives with an empty `delta`. Skipping empty input skips the very call that closes the message.

The end-of-message signal is the `final` field, which is `true` on exactly one batch per message. She should check `final` before looking at whether `delta` has content, and add the divider whenever `final` is `true`, empty `delta` or not.